# How to take the rollup inventory in the TRES Finance plugin

The tres-rollup-rules skill, part of the TRES Finance plugin for Claude Code, proposes rollup rules, which consolidate repetitive sub-transactions into one entry per day or month. Before looking for candidates, the skill has Claude take an inventory. Alongside the wallet list, two queries do the work.

**1. Fetch the rules that already exist.**

```graphql
query ExistingRules { subTransactionRollupRule { totalCount results { id name interval status startDate endDate createdBy lastSuccessfulRunAt rule } } }
```

The `rule` field holds the JSON configuration, with keys such as `internal_account_id`, `asset_id`, `platform`, `balance_factor` and `fees`.

**2. Sort those rules by status.** Record each (account, assetKey, direction) tuple that an Active or Pending rule covers, and skip those tuples later so that coverage is not duplicated. Disabled rules are ignored, because they are superseded versions and provide no live coverage.

**3. Read the rule names.** They show the naming convention that the organization follows, and the skill asks Claude to learn it at this point.

**4. Count the sub-transactions in scope.**

```graphql
query InScope($ts_Gte: DateTime, $ts_Lte: DateTime) {
  subTransaction(timestamp_Gte: $ts_Gte, timestamp_Lte: $ts_Lte) { totalCount }
}
```

When the analysis covers all history, leave the timestamp arguments out entirely.

**5. Report the totals.** The skill gives Claude this template: "Found X wallets, Y existing rules (Z active), N sub-transactions in scope."